A restarted Claude Code self-hosted runner may take an earlier session that failed to start, for example on a git credentials error, even though you have just created a new session on a different repository. The order of actions prevents this. Restart the runner and create the new session only after the failed session is out of the way, which you accomplish by choosing to archive or delete it. This holds for self-hosted environments, in public beta on Team and Enterprise plans.